**"Deprecated" usually means it keeps working for ages. Was that true of fast mode on Claude Opus 4.7?**

The window was about a month. Fast mode for Claude Opus 4.7 was deprecated on June 25, 2026, with removal set for July 24, 2026. After removal, requests to `claude-opus-4-7` that included `speed: "fast"` would return an error.

Don't count on the gentler handling that Claude Opus 4.6 received. When fast mode was removed there on June 29, 2026, `claude-opus-4-6` requests with `speed: "fast"` ran at standard speed and standard rates without an error. For Claude Opus 4.7, the announced outcome was an error, and the migration path was fast mode for Claude Opus 4.8.